**What does `--admin` change on `ant auth login`? And I've seen `--scope "org:admin"` too. Same thing?**

They differ. `--admin` adds the `org:admin` scope on top of the scopes a sign-in already requests. That widens the reach considerably: a usual `ant` CLI sign-in works within one workspace, and an admin sign-in can make changes across your whole organization through the Claude Admin API.

`--scope "org:admin"` is the fallback. Use it in place of `--admin` when the sign-in fails with `This organization doesn't allow signing in without an API key`:

```bash
ant auth login --profile admin --scope "org:admin"
```

The token from that route can manage the organization but can't call Claude.